Planning her own orientation talk, the director of a civil rights clinic wants to know which basics her students will already have covered. Part 1 of the `/ramp` walkthrough in Anthropic's legal-clinic plugin (anthropics/claude-for-legal) draws on the clinic's configuration file and handbook to cover five topics interactively:

- Practice areas are what the clinic handles, what it doesn't, and where to refer an out-of-scope issue.
- Clients covers who they are, what they face and which languages they speak.
- Jurisdiction covers the courts, the judges and the local quirks.
- Case management explains how cases are tracked, where files live and what a well-documented case looks like.
- Supervision explains how review works in this clinic.

On supervision, the skill tells Claude to be specific about what review happens before anything goes to a client or a court, such as a review queue or a check with a named professor.